**Would Google Cloud still take my old computer use tool on Sonnet 5.5?**

*I hear the Claude API won't accept the computer use tool version we used with Claude Sonnet 5. We also have a Google Cloud setup, so I assume I can route those jobs there.*

Routing there would not help. When Claude Sonnet 5.5 launched on September 28, 2026, the earlier `computer_20251124` computer use tool was not accepted on two platforms: the Claude API and Claude Models on Google Cloud (Google managed). This was one of five ways in which code written for Claude Sonnet 5 could break on the newer model, so requests that carry `computer_20251124` need attention on both platforms.